**Worked example: wrapping a build while a session is in progress**

Suppose a founder has used the anthropics/launch-your-agent repository to build a Claude Managed Agent, has one passed run and a second session underway, and asks Claude Code to wrap up. The repository's `wrap-up` skill directs the work as follows.

Claude starts in `./my-agent/` and reads the build's state from `build-sheet.json`, `IDS.env`, `NEXT-DIRECTIONS.md`, `outcome.md`, `evals/` and the current `agent-overview.html`. Finding that the second session is still `running`, it tells the founder and asks through AskUserQuestion whether to wait or to wrap with what is done. Had nothing been launched yet, it would have wrapped the plan alone and marked the status "○ Planned".

The founder chooses to wrap now. In the "Here's what you built" table, every primitive that exists gets a row with its emoji, a plain description, its setting, its live ID and the page card where it appears. If the build deliberately skipped a memory store, that primitive shows up as a muted row pointing to NEXT-DIRECTIONS. The run log table beneath records run, rubric version, verdict and a one-line note.

For "Here's what's next", Claude picks one or two extensions from the v1/v2 plan by their value to this use case. If the runs repeat themselves, a memory store is a standard candidate. Others are Slack or email delivery through an `always_ask`-gated connector, making a mocked connector real, and a generated interface.

The hygiene sweep then archives the finished session, looks for literal dates in the deployment's `initial_events`, and verifies that the key never lived outside `.env`. With no golden case on file, the passed run is saved as `evals/case-01/expected.md`.